**Q: I spend every Friday afternoon piecing together our team's status update. Can Claude take that off my plate?**

Yes, Claude Tag can draft it. Two things need to be in place: Claude Tag has to be in your team's channel, and your team's tracker has to be connected. Then you set up a routine, which is standing work that Claude runs on a schedule. The routine has Claude gather the week's information and post a draft digest in the channel. Because the draft lands where the whole team can see it, anyone can reply to correct it before the project lead forwards it on.